**Q: New to this. What does the /brief skill in Cowork's Legal plugin need access to? I figured I'd only hook up the place we keep our reviews.**

Connect more than that, because `/brief` reads across several tools. In Claude Cowork, first open the Legal plugin and add it, which gives you the `/brief` skill. Then connect the tools the skill draws on:

- your inbox
- your calendar
- your task tracker
- your chat
- wherever your reviews and decisions are stored

The skill reads across all of them. Its scheduled morning memo, for example, reads the inbox, tracker, and chat to tell you what's due today, what's new, and what's urgent.